**People lists in a Claude Approvals policy file**

A people list names accounts in the Claude Approvals policy file, `.claude/approvals.yml`. It appears in two places: as a set's `from` value under `seats`, where it says who counts toward approval, and under `findings`, the rule key for who may close a classifier's finding. It is written as one item or as a list in brackets. Only accounts with write access to the repository count.

```yaml
seats: [{ count: 1, from: [ana-acme, acme/payments] }]
```